**A chat backend in Ruby that tells OpenTelemetry which conversation a call belongs to**

A chat backend handles many conversations, so the identifier of the current one is supplied with each Claude API call. With the Anthropic Ruby SDK, leave `model`, `max_tokens` and `messages` as they are and add a per-request hash beside them. That hash is `request_options:`, its tracing entry is `open_telemetry:`, and the key holding the identifier is `conversation_id`.

```ruby
client.messages.create(
  model: "claude-opus-5-6",
  max_tokens: 1024,
  messages: [{role: "user", content: "What time do you open?"}],
  request_options: {open_telemetry: {conversation_id: "conv_42"}}
)
```